**Q: We already have an escalation matrix. I assume the claude-for-legal commercial-legal setup interview will still make me answer every escalation question?**

No. When you share a matrix during the cold-start interview, which is the first-run setup of Anthropic's commercial-legal plugin, the skill instructs Claude to read it, extract the matrix directly, confirm anything ambiguous and skip the escalation questions.

Those questions are for users who have no matrix to upload. In that case Claude is told to ask them and then, at the end of the escalation part, offer to write up the answers as a standalone escalation matrix. It holds the same content just captured, formatted so the team can circulate it, post it on the wiki or hand it to someone new.